An Etsy seller who needs the same change on many listings, whether new prices, added tags, a category, colour or occasion, or a different shipping profile, can make it in one bulk edit through Claude. Each listing is displayed in its before and after state, the edit can be scheduled, and it can be undone. The Claude marketplace plugin that does this is called Bulk Edit Listings for Etsy.